`cma-server` and `cma-sandboxes` are the pair of Helm charts shipped in the release archive of self-hosted Claude Managed Agents. Between them they run the whole stack on a Kubernetes cluster, with one exception: neither chart contains the PostgreSQL database, which stays outside both. The install steps are written for Google Kubernetes Engine (GKE). Another kind of cluster follows the same steps, although its cluster prerequisites and a few chart values differ.